# Working With Several Claude Code Sessions at Once

Claude Code, Anthropic's agentic coding tool, can run as several sessions and agents side by side. Versions 2.1.229 and 2.1.232 changed how those sessions find, name and address one another.

**Addressing a session.** With 2.1.232, typing `@` in the prompt lets a user mention another Claude session by name. Claude then reaches that session directly with the `SendMessage` tool. The same release let `SendMessage` deliver to a bare name when it exactly matches one live session. Before that, it first asked to confirm with a ref.

**Keeping names distinct.** Version 2.1.232 also made names unique among the interactive sessions on one machine. When a session is started with, or renamed to, a name that another live session already uses, it receives a `name-word-word` variant, and the user is told. Two rows were added to `/config`: "Dialog expiry" and "Messages from your other sessions". The second row chooses whether inbound cross-session messages are accepted, held or refused.

**Seeing what is out there.** The `ListAgents` tool gained labels earlier, in 2.1.229. It marks disconnected Remote Control sessions as `offline` and labels the user's cloud sessions as `cloud`. That release also documented the command for resuming the most recent Remote Control session:

```bash
claude remote-control --continue
```

**Agents inside one session.** A subagent is an agent that a session spawns. Version 2.1.232 switched subagent forking on by default, so a subagent with `subagent_type: "fork"` inherits the full conversation and the prompt cache. In interactive sessions, agent spawns that are not teammates began running in the background by default in the same release.